Imagine an `admin` profile in the `ant` CLI that was first logged in against a different base URL and is now being reused for `org:admin` work on Anthropic's Admin API. It still has that original URL, because existing profiles keep whatever base URL their first login had. Pointing it at Anthropic's API takes a separate step, the `ant profile set` command applied to the `base_url` key:

```bash
ant profile set base_url https://api.anthropic.com --profile admin
```